# Decision Guide: Three Zoom Video SDK Symptoms and Where to Look

The Video SDK runbook in the partner-built Zoom plugin of Anthropic's `knowledge-work-plugins` repository contains a fast decision tree with three branches. Each branch leads back to one of the runbook's preflight checks.

**Is there no media stream?** Check the lifecycle order, because `getMediaStream` must come after `join`. The full sequence that the runbook requires starts with `createClient()`, continues with `init()` and `join()`, reaches `getMediaStream()` fourth, and ends with `startAudio()` / `startVideo()`. The runbook warns that calling stream APIs ahead of `join()` causes silent failures, so an absence of errors does not show that the order is right.

**Does only local video work?** The decision tree attributes this to a missing event-driven remote attach flow. Remote video should not be assumed to render automatically. The runbook calls for participant video to be attached and detached in response to events, with handling for users joining and leaving and for changes in a peer's video state.

**Does the join fail with an auth error?** The tree names two causes, a mismatch in the JWT claims or an expired token. The JWT is the Video SDK token, and the runbook requires that it be generated server-side. The claims to validate are `app_key`, `role_type`, `tpc`, `iat` and `exp`. One mismatch gets a check of its own: `tpc`, the topic claim, must agree with the topic that the clients use when they join.